**Q: I'm new to this. My app searches our help center, gets two articles back, and then calls Claude. Do the articles and the question go in separate messages?**

They go together. When your app searches before calling the Claude API, it sends the customer's question and one `search_result` block for each article it found, all in one user message. For two articles, the blocks in that message look like this in Python:

```python
[
    {
        "type": "search_result",
        "source": "help.example.com/returns",
        "title": "How to return an item",
        "content": [{"type": "text", "text": "Start a return from the Orders page. Returns are free."}],
        "citations": {"enabled": True},
    },
    {
        "type": "search_result",
        "source": "help.example.com/refunds",
        "title": "When you get your refund",
        "content": [{"type": "text", "text": "Refunds arrive within 5 business days."}],
        "citations": {"enabled": True},
    },
    {"type": "text", "text": "How do I return an order?"},
]
```

Both articles need citations enabled, since mixing enabled and non-enabled search results returns an error.